A public library's Ruby app lets an agent re-tag its catalog in bulk while other helpers answer smaller questions in the same session. To work out which helpers belonged to the bulk job, the developer grouped them by creation time, and the groups kept picking up strays.

Claude Managed Agents (beta) labels this directly. The bulk job is a workflow run, the execution of an agent-written program that runs many agents in session threads. Every thread of a run carries the run's ID in `workflow_run_id`, and so does the `session.thread_created` event that announces it. Grouping on that value replaces the timestamp guess.

Threads outside any run, and their creation events, leave the field empty. The Ruby SDK shows that as `nil`. It is `null` in JSON, `None` in Python and Rust, `Optional.empty()` in Java, and `""` in Go.